The anchor activity in a science lesson from Anthropic's `k12-lesson-differentiation` skill is a standard-aligned extension for early finishers. It cannot be busywork and must require the foregrounded SEP (science and engineering practice) of the lesson. Claude writes it student-facing in `shared.anchor_activity`, and it appears at the end of the lesson plan and on all three worksheets. An anchor activity that exists only as a description in the plan counts as a failure.